**Answering tool calls that wait on you in Managed Agents**

When calls in a Claude Managed Agents (beta) session show `evaluated_permission` as `"ask"`, each one needs its own answer. That answer identifies the call by its tool-use event ID (`tool_use_id`) and gives a verdict of `"allow"` or `"deny"` (`result`). You can add `deny_message` to say why a call was refused. The event that carries these fields is `user.tool_confirmation`, and you can batch multiple answers into a single `events` request, as this Python SDK call does:

```python
client.beta.sessions.events.send(
    "sesn_011CZkZAtmR3yMPDzynEDxu7",
    events=[
        {
            "type": "user.tool_confirmation",
            "tool_use_id": "sevt_011CZkZbMpR8aS3Wtv5Yq2Ln",
            "result": "allow",
        },
        {
            "type": "user.tool_confirmation",
            "tool_use_id": "sevt_011CZkZcNqT9bT4Xuw6Zr3Mo",
            "result": "deny",
            "deny_message": "Do not create issues in the production project. Use the staging project.",
        },
    ],
)
```